# Questions from a platform's operations team about linked billing

**What changes when a customer links?**
In linked billing, which is in beta, the customer connects its Claude Console organization to our app using OAuth. We keep a connection ID in place of its API key, we run Claude for it, and Anthropic bills it directly.

**Does each linked customer bring its own rate limits?**
No. Requests run in our organization, and all linked customers draw on our rate limits, model access, and service tier. Settings in the customer's organization, including IP allowlists, encryption keys, and data retention, don't apply. Our agreement with Anthropic governs how content is handled.

**If a customer can't pay, does the charge fall to us?**
It doesn't. Anthropic refuses the request and doesn't bill us for it.

**How do we tell the refusals apart?**
- 402: the customer hit its spend limit, or Anthropic can't currently bill it (out of credits or suspended, for example). The customer has to act by checking its limits and billing in the Claude Console.
- 403: Anthropic can't bill the customer for any other reason.
- 503: Anthropic can't confirm at this moment whether the customer can be billed. We retry with backoff and keep the error out of the customer's view.

**Can we keep the feature running for a customer who is refused?**
That is our choice. We can pause the feature until the customer resolves the problem, or resend the request as platform-paid and absorb the cost. If we cover it, we tell the customer for how long.

**Can we report what a customer paid Anthropic?**
No. We see each customer's usage and what it costs us, but the amount the customer actually pays is never shown to us.